**Q: Claude Tag is launched and answering in our test channel. Is there a walkthrough for what I should do next as the admin?**

Yes. The Claude Tag admin guide on Claude Academy, at `academy.claude.com/tutorials/claude-tag-admin-guide`, is a tutorial about what comes after launch. It covers access, spend, and a phased rollout.

Claude Tag is Claude working in your team's Slack channels, available on Team and Enterprise plans. Setup connects Claude to Slack and turns Claude Tag on, while access to other tools, such as an issue tracker or data warehouse, comes afterward. Two admin pages are useful alongside the tutorial. At `claude.ai/admin-settings/claude-tag`, **Claude's access** holds what Claude can reach, and `claude.ai/admin-settings/usage/claude-tag` is where you change the spend limit.